A support engineer at a webinar reseller hears that linked Zoom accounts stop working an hour after customers connect them. She wants a new token using what the app already stored.

Zoom User OAuth 2.0 access tokens last 1 hour, and the last step of the flow is refreshing them. The app uses the `refresh_token` it received when it exchanged the authorization code; the Zoom plugin's Authentication Guide, in Anthropic's `knowledge-work-plugins` repository, gives that token a 15-year lifetime. The refresh is a POST to `https://zoom.us/oauth/token` with Basic auth (base64 of `clientId:clientSecret`) and a form-urlencoded body:

```bash
curl -X POST "https://zoom.us/oauth/token" \
  -H "Authorization: Basic $(echo -n '{clientId}:{clientSecret}' | base64)" \
  -H "Content-Type: application/x-www-form-urlencoded" \
  -d "grant_type=refresh_token&refresh_token={refreshToken}"
```